Eight flagged responses out of ten looked like eight bugs to the developer of a podcast script-editing tool running on Claude Opus 5.5. He opened eight tickets. The code had rewritten the history exactly once, at turn 3.

The Claude API's preserved thinking check explains the gap. Each `thinking` block's `signature` records the conversation that produced it, and an edit to an earlier turn makes the replayed history stop matching that record. Under the `drop_block` behavior, the API drops the mismatched reasoning and reports it in `input_transformations`. Since a failed block fails again whenever a later request replays it, a ten-turn conversation with one edit at turn 3 shows entries on eight responses while containing only one break.

He can close seven tickets, record a single break for the conversation, and look for the code that made the turn 3 edit.